Console Admin API keys carry two conditions in a Claude Console organization. The first concerns who makes them: only admins can create these keys, which manage the whole organization. The second concerns timing. To read activity records (the Activity Feed) through the Compliance API, the API that reads records for audits, use a Console Admin API key that was created after the Compliance API was turned on.